**Why a removed channel can reappear in Claude Tag**

A Slack channel that was removed from Claude Tag can be set up again under a new identifier the next time Claude is used in it. The cause is that the `enabled: false` stored on the channel is deleted together with its other settings, which returns the channel to inheriting. An administrator whose aim is to keep Claude out of a channel therefore does not reach it with Remove Slack Channel, the `DELETE /v1/organizations/claude_tag/slack_channels/{id}` request in Anthropic's beta API.